**`gcloud auth application-default login` for Claude Code**

`gcloud auth application-default login` creates the Application Default Credentials that Claude Code uses with Claude Models on Google Cloud (Anthropic managed) when you authenticate with a Google account. Run it in your shell and sign in with the account that holds the `roles/claude.user` IAM role:

```bash
gcloud auth application-default login
```

If `GOOGLE_APPLICATION_CREDENTIALS` is set, unset it. As long as that variable has a value, Claude Code reads the file it names and ignores the credentials that the command saved.